A legal operations manager at a beverage company is sorting a mixed stack of contracts: a new hire's paperwork, a supplier's master agreement, a deal ending a dispute and a purchase of another firm's brand assets. She wants to know which categories an IP review will recognize. The ip-clause-review skill, in the ip-legal plugin of Anthropic's anthropics/claude-for-legal repository, asks "What kind of agreement is this?" in Step 1 (Orient) of its workflow and distinguishes these types: employment, consulting or SOW (statement of work), vendor MSA, in-license, out-license, collaboration or JDA, settlement, acquisition or asset purchase, and other. Her stack maps to employment, vendor MSA, settlement, and acquisition or asset purchase. The type matters because the skill tells Claude to run the assignment gap check first for employment, consulting, SOW or work-for-hire documents. A contract that fits none of the named types falls under other.